Marta builds tooling for a logistics firm, and her script works with agent sessions that contain several threads. One thread has served its purpose, and she wants to put away that thread alone without sending a call aimed at the whole session.

The Claude API beta reference lists an operation for this, Archive Session Thread. A session thread is addressed underneath its session, so the path needs two identifiers, `session_id` and `thread_id`, followed by `/archive`:

```
POST /anthropic/v1/sessions/{session_id}/threads/{thread_id}/archive
```

The method is POST. The reference also has a session-level call, `POST /anthropic/v1/sessions/{session_id}/archive` (Archive Session), whose path carries no thread identifier. Marta's script uses the longer path, with `/threads/{thread_id}` in it, because her target is a single thread.